Every morning since spring, a plant's shop-floor system has saved a new file into the same shared folder. A shift supervisor asks Claude to pull the data together and expects it to work through all of them.

The data-consolidate skill, part of Anthropic's Claude for Manufacturing plugin, gives a different instruction for this case. The skill joins a plant's scheduled exports and connector data into one working dataset, and when the export folder holds months of daily files, it tells Claude not to read everything. Claude offers the supervisor a choice of two options: the latest drop, meaning the most recent files to arrive, or a named date range. After the supervisor chooses, Claude states which of the two was used. This happens during Discover, the first step of the workflow, before any sources are joined.